A fourth-grade teacher wants three versions of a fractions handout for students working at different levels, and she asks how the versions will be marked when she passes them out.

When a teacher asks for leveled or tiered student materials, Anthropic's `k12-lesson-plan-creation` skill labels them Group A / B / C. The letters have fixed meanings:

- Group A is below grade level.
- Group B is at grade level.
- Group C is above grade level.

The skill's output contract also says that level wording stays in the teacher-facing documents, which are the lesson plan and the observation template. A student's handout reads "Group A" without saying "below grade level." The labels apply when the teacher has requested leveled or tiered materials, as this teacher did.